# How Claude prompt caching writes and finds entries

Prompt caching lets the Claude Messages API resume from a prompt prefix that it has already processed. A *breakpoint* is a content block marked with `cache_control`, and a *prefix* is everything from the start of the prompt up to a given block. Writes and reads follow different rules, and the difference explains most cache behavior.

**Writing.** A marked block produces exactly one cache entry, which is a hash of the prefix that ends at that block. Positions before the breakpoint get no entries of their own. The hash is cumulative: it covers all content up to and including the marked block. An edit to the marked block, or to any block ahead of it, therefore gives the next request a different hash.

**Reading.** On each request, the system first computes the prefix hash at the breakpoint and checks whether the cache holds a match. When it doesn't, the system steps back one block and tests the prefix hash there, then steps back again. This backward walk is the *lookback*. It searches for entries that prior requests wrote. It does not detect content that happens to be stable and cache it.

**The window.** Each breakpoint gets at most 20 checks, and the breakpoint's own position is the first of them. After 20 positions with no match, checking ends, unless the request has another explicit breakpoint, in which case checking resumes from there.

These rules are why one breakpoint at the end of the static content can be enough. Automatic prefix checking finds the longest prefix that an earlier request already wrote, within the window, and reads it from the cache.